**Has anyone at Alter Domus said in their own words why they wanted one shared AI platform?**

Wilson Tsai, Head of Data & AI Engineering at Alter Domus, addressed this in Anthropic's case study of the private markets fund administrator. He said: "We didn't want ten teams building ten different ways to ask an AI a question. Claude gave us one platform we could govern properly and still get out of people's way fast enough that they'd actually use it." His comment names two aims: proper governance of the company's AI use, and enough speed that employees would adopt the tool. The platform he describes is built on Claude and runs on Amazon Bedrock.